**Tracking CA certificate changes on a tunnel**

Changes to a tunnel's inner-TLS CA certificates show up in the Claude Compliance API activity feed at `GET /v1/compliance/activities`. Whether a certificate was added or revoked, the entry names it in `certificate_id` and names the tunnel in `tunnel_id`; a `certificate_fingerprint` can be present too, but it may be missing or null. An addition has the type `tunnel_certificate_added`, while a revocation has the type `tunnel_certificate_revoked`.